`Content-Type` and `Authorization` are the only two headers in Anthropic's curl request for beta token counting with Claude on Google Cloud (Google managed). The first declares that the body is JSON, and the second carries a bearer token from the gcloud CLI:

```bash
-H 'Content-Type: application/json' \
-H "Authorization: Bearer $(gcloud auth application-default print-access-token)"
```

There is no `anthropic-version` header in this request, because the version goes in the body as `"anthropic_version": "2026-10-21"`.